While debugging a travel-planning server, Jonas reads a saved conversation. The user asked about the weather in Paris and London, the model requested both forecasts, and his code sent back only the Paris one.

This is a Model Context Protocol (MCP) server using sampling, the feature for requesting model generations through the client, and the sequence is invalid. The assistant message held two `get_weather` tool uses, `call_abc123` for Paris and `call_def456` for London. A user message that answers only `call_abc123` leaves one tool use unresolved. In the valid sequence, that single user message carries both results, `toolUseId: "call_abc123"` with "18°C, partly cloudy" and `toolUseId: "call_def456"` with "15°C, rainy", and the assistant's text response comes after it.

Sampling is deprecated as of protocol version 2026-07-28. Jonas's existing server SHOULD migrate to integrating directly with LLM provider APIs; new implementations SHOULD NOT adopt sampling.